**Q: I've got a pile of old Managed Agents sessions from testing. Which call gets rid of one for good?**

Use the Delete Session endpoint, part of the beta Claude API. Send an HTTP DELETE to `/v1/sessions/{session_id}`, putting the ID of the session you want gone in the path. The removal is permanent, so check the ID before sending. On the Claude API the request looks like this:

```bash
curl https://api.anthropic.com/v1/sessions/$SESSION_ID \
    -X DELETE \
    -H 'anthropic-version: 2026-10-21' \
    -H 'anthropic-beta: managed-agents-2026-04-01' \
    -H "Authorization: Bearer $ANTHROPIC_API_KEY"
```

A successful call answers with a confirmation object whose `type` is `"session_deleted"`.